Students in an online drawing course complain that the instructor's video on the course site stays blurry, too soft to show pencil strokes. The site's engineer wants to know why it never reaches HD.

The course embeds the Zoom Meeting SDK for Web. For video stuck at low resolution, the troubleshooting guide in the Zoom plugin for Claude gives this cause: SharedArrayBuffer, a browser JavaScript feature, is not available on the page. Two log lines diagnose it:

```javascript
console.log('Cross-origin isolated:', window.crossOriginIsolated);
console.log('SharedArrayBuffer:', typeof SharedArrayBuffer === 'function');
```

The solution is to add the COOP and COEP headers, short for Cross-Origin-Opener-Policy and Cross-Origin-Embedder-Policy:

```
Cross-Origin-Opener-Policy: same-origin
Cross-Origin-Embedder-Policy: require-corp
```

The engineer runs the diagnostic in the browser console, configures the site to serve both headers with those exact values, and logs the two checks again.